An on-call engineer at a tutoring marketplace keeps getting paged when Zoom starts refusing requests during the evening rush. He wants to see how much allowance is left while calls are still succeeding.

Two response headers give that view, according to the REST API common-errors reference in the partner-built Zoom plugin for Claude, in Anthropic's knowledge-work-plugins repository: `X-RateLimit-Remaining` and `X-RateLimit-Type`. Both are read from the response to a Zoom API call, and the reference's snippet logs the remaining figure with the type in parentheses.

```javascript
const remaining = response.headers.get('X-RateLimit-Remaining');
const type = response.headers.get('X-RateLimit-Type');

console.log(`Rate limit remaining: ${remaining} (${type})`);
```

The engineer adds these lines after each request. When the limit is exceeded, Zoom returns 429 Too Many Requests, for which the same reference recommends exponential backoff.